**Cloud credential files stay on the device**

Starting a session on a remote machine over SSH does not transfer the user's AWS, Azure, or Google credential files from the device. Where a configuration needs such a file on the remote side, as with a Google credentials file on a Linux or macOS host in version 20.12914.0 or later, the user prepares the host personally in a terminal there. This no-copy behavior holds for SSH remote sessions in Claude Desktop on third-party (3P).